**Can one request give me a workspace's effective Claude API limits, inherited ones too?**

Yes. Add the query parameter `include_inherited=true` to the Rate Limits API call `/v1/organizations/workspaces/{workspace_id}/rate_limits`. Without it, the endpoint reports only overrides, meaning values stored on the workspace itself. With it, the response also shows the values that the workspace inherits from the organization. In the Python SDK:

```python
import anthropic

client = anthropic.Anthropic()

rate_limits = client.organization.workspaces.rate_limits.list(
    "wrkspc_01JwQvzr7rXLA5AGx3HKfFUJ",
    include_inherited=True,
)
```

The parameter defaults to `false`, and a value that isn't a boolean returns a 400 error. Each limit's `source` tells you whether it is an override (`{"type": "workspace"}`) or inherited (`{"type": "organization"}`). The call requires Admin API credentials.